# Exercise set: match the Claude Platform need to its identifier

Try each problem before reading its answer. All dates are in 2026.

**Problem 1.** A batch job on Claude Sonnet 4.6 must write one very long structured document in a single turn. Which release helped, and what did it require?

*Answer.* On March 30, the Message Batches API raised its `max_tokens` cap to 300k for Claude Opus 4.6 and Claude Sonnet 4.6. The request had to carry the `output-300k-2026-03-24` beta header, a value that opts a request into the beta. Long-form content and large code generation were the other named uses.

**Problem 2.** Assign each beta header to its launch: `advisor-tool-2026-03-01`, `managed-agents-2026-04-01`, `output-300k-2026-03-24`.

*Answer.* The first belonged to the advisor tool (April 9), the second to Claude Managed Agents (April 8), and the third to the 300k batch output cap on Claude Opus 4.6 and Claude Sonnet 4.6 (March 30). In all three cases the date inside the header differs from the launch date, so a header cannot be guessed from the day a feature shipped.

**Problem 3.** A team wants its Claude API resources described in files that can be versioned. Which tool offered that?

*Answer.* The `ant` CLI, a command-line client for the Claude API launched on April 8, versioned API resources in YAML files. It also brought native Claude Code integration and faster interaction with the API.

**Problem 4.** A configuration file reviewed in March names `claude-3-haiku-20240307`. How long did it have?

*Answer.* That ID is Claude Haiku 3, whose deprecation was announced on February 19 with retirement scheduled for April 20. Anthropic recommended migrating to Claude Haiku 4.5.